**Spacefast in the Claude marketplace: an overview**

Spacefast is a plugin listed in the Claude marketplace under the tagline "Build and share your AI work". Its listing says that it turns an idea into something shareable, and it names four kinds of output: a website, a dashboard, a report or a small web tool.

Work can reach Spacefast by two routes. A user can build the item in the conversation with Claude, or bring something that they already made. Either route ends with publishing through Spacefast.

Publication does not freeze the result. The Spacefast listing describes continued improvement through chat and names these actions:

- changing the content or the design
- sharing a preview
- choosing who can open the work
- connecting the user's own domain
- restoring an earlier version

An account connection underlies the publishing side. Users of the plugin connect their Spacefast account in order to publish and to manage their team's Spaces. The word "Space" also appears in many of the plugin's tool names, among them `choose_space`, `archiveSpace`, `addSpaceLabel`, `applySpaceRuntimeChanges`, `analyzeSpaceSourceConnection` and `acknowledgeSpaceContentSync`. Two further listed tools, `cancelBuild` and `askDocs`, do not carry the word.